**`messages` in Inference hooks: three assumptions to drop**

`messages` holds the transcript sent to a Claude Enterprise organization's AI security server, and its layout is looser than a simple dialogue. Tool results are filed under the `user` role, matching the public Messages API content model. Roles don't always alternate, since a turn whose blocks are all excluded is omitted entirely. A `tool_use_id` can also repeat across several `tool_result` blocks when an application uses async tools, which answer a call right away and send the output later.